**We're pinned to release 0.16.0 of self-hosted Claude Managed Agents. I figured we'd move GKE to 1.36 first and just roll back if it misbehaves. Fine?**

That plan depends on a rollback that isn't available. GKE can't move a cluster back to an earlier minor version, so once you are on 1.36 there is no returning that cluster to 1.35.

For an install of release 0.16.0, keep the cluster on GKE 1.35 and hold automatic upgrades so GKE doesn't move it for you. The Agent Sandbox add-on still needs at least 1.35.2-gke.1269000. The advice to upgrade to 1.36.3-gke.1767000 or later applies to a new install of the latest release.